When deciding which credentials a Claude Managed Agents (beta) agent may hold, one category is excluded outright. Vaults are where credentials for an agent are kept, yet this category stays out of vaults as well, and no choice of environment changes that. The excluded credentials are those for the Claude API itself: an API key or an access token. A developer whose sandbox can reach `api.anthropic.com` should still withhold both from the agent.